A finance partner exports token counts every month and multiplies them by rates in a spreadsheet, because Claude Desktop shows his company's usage only in tokens.

On third-party (3P) deployments, v1.37937.0 (2026-08-25) added cost estimates to the Usage page, off by default. Three keys control them. `inferenceModelPricingEnabled` shows an estimated cost alongside the token counts, priced at Anthropic list price. `inferenceModelPricing` supplies per-model rates. `inferenceModelPricingMultiplier`, a number between 0 and 1, scales every estimate.

The version matters for the last two. Those rate keys take effect from v1.37937.1, and in v1.37937.0 the estimates use list price. If his company pays its own rates, the administrator should move the fleet to v1.37937.1 or later, turn on `inferenceModelPricingEnabled`, and then supply the rates or the multiplier. The figures shown are estimates.